Because the Claude API executes web search and other server tools itself, in an agentic loop on the server side, a lengthy research request can come back before Claude has finished. The API might pause the loop on such a long-running turn. The fix is to pass that response back exactly as received in a subsequent request, and Claude then continues. An application recognizes the situation by a stop reason of `pause_turn`.